One shared function in a pharmacy-software company's tooling tries to pass an employee restriction to both of its Claude session listings. The developer notices that only one listing can be narrowed that way.

This asymmetry is built into the Compliance API session endpoints, which Claude Enterprise organizations can use. The remote session list, `/v1/compliance/apps/sessions/remote`, covers sessions in the cloud and can be filtered to specific users. That filter takes user IDs, which come from the List organization users endpoint, so the tool fetches those first.

The local session list, `/v1/compliance/apps/sessions/local`, covers sessions on users' machines and has no user filter. The function should apply the restriction to the remote call alone. Listing sessions across the whole organization has no prerequisite and needs no user IDs.